An online radio station is writing a runbook for the day its encryption key becomes unusable. Its playlist backend relies on organization-wide event callbacks from Claude Platform, and the draft assumes they will keep arriving no matter what happens to the key.

That assumption needs correcting. Organization webhooks (beta) stay available on the Claude API when an organization uses customer-managed encryption keys (CMEK), so adopting a key doesn't remove the feature. However, while Anthropic can't use the key of the organization's Default Workspace, the organization webhook endpoints that depend on that key lose their events.

The runbook should therefore name the Default Workspace's key as a dependency of the playlist backend, and it should state that events for those endpoints are lost during any period when Anthropic can't use the key.